**`/mcp` and `claude mcp remove` before a file transfer test**

`/mcp`, run at the Claude Code prompt, finds or turns off an entry for an MCP server, and it lists a replaced connector as hidden. `claude mcp remove`, run in your terminal with the entry's name, removes an entry that you added yourself. Use them before testing experimental connector file transfers. If Claude Code has another entry for the same server, for example from a plugin or an administrator, it uses that entry in place of the Connectors Directory connector, so remove or disable every such entry.